The grader in Claude Managed Agents (beta) scores each rubric criterion independently. It is a separate evaluator that checks an outcome's artifact against the Markdown `rubric` sent in `user.define_outcome`. Because every criterion is judged on its own, wording matters. "CSV has a numeric `price` column" is explicit and gradeable, which is the right style. "Data looks good" is vague, and criteria of that sort make the iterate, grade and revise loop noisy.